**Q: We left the expiry on our Enterprise Frontier Safeguards S3 bucket at the default of roughly seven years, so I assume summaries stay that long too. Right?**

No, summaries have a shorter limit. In a customer-owned Amazon S3 bucket for Enterprise Frontier Safeguards (EFS, in beta), the setup file's `ReviewExpiryDays` value (`review_expiry_days` in Terraform) sets how many days Safety Case files and your team's responses last. A summary, however, expires after 28 days whenever 28 days comes sooner than that value. With the default of 2,555 days, a summary therefore expires at 28 days. Raising the setting, even to the maximum of 9,999, doesn't extend a summary's life.